**The `references/team-chat.md` file in the Zoom plugin**

`references/team-chat.md` is a reference file in the rest-api skill of the partner-built Zoom plugin, which lives in the GitHub repository anthropics/knowledge-work-plugins. The Zoom plugin is a Claude plugin for planning, building and debugging Zoom integrations. The file describes itself as the authoritative endpoint inventory for the Zoom Team Chat API, and it mirrors the official Zoom API Hub OpenAPI document for that product area. Its full path in the repository is:

```
partner-built/zoom-plugin/skills/rest-api/references/team-chat.md
```